**Q: Which guidelines were added to the athlete meal plan prompt in the Vertex AI course?**

The Claude with Google Cloud's Vertex AI course added six guidelines to a prompt asking Claude for a one-day meal plan for an athlete that meets their dietary restrictions:

1. Include accurate daily calorie amount
2. Show protein, fat, and carb amounts
3. Specify when to eat each meal
4. Use only foods that fit restrictions
5. List all portion sizes in grams
6. Keep budget-friendly if mentioned

Each one describes a quality of the finished plan. The sixth is conditional and applies only if budget is mentioned. In testing, adding these guidelines raised the prompt's evaluation score from 3.92 to 7.86.